To offer its own customers zero data retention (ZDR) on Claude, a company has to find the terms that apply. They are in the Verification Portal at portal.anthropic.com/programs/platform-terms, under **Platform Zero Data Retention terms**. The Claude Console is the entry point to the portal for organizations on Claude Models on Google Cloud (Anthropic managed) or Claude Platform on AWS. When the terms are missing there, three questions go to the account team, or to Anthropic sales if there is none: can ZDR be offered, which terms apply, and how are they accepted?